**My poller pages through every Claude Enterprise invite just to see whether one contractor has accepted. There has to be something leaner, ideally with a read-only key.**

There is, as long as you have the invite's ID. The Admin API endpoint `GET /v1/organizations/invites/{invite_id}` returns exactly one invite, and the scope it requires is `read:members`, so no write access is involved. The Python SDK method is `retrieve`:

```python
client = anthropic.Anthropic()

invite = client.organization.invites.retrieve("invite_01QrStUvWxYzAbCdEfGhIj")

print(f"email: {invite.email}")
print(f"status: {invite.status}")
```

Pass the `invite_`-prefixed `id` that was returned when the invite was created, then look at `status` to see whether it still reads `pending` or has moved to `accepted` or `expired`.